**Two services, two priorities: which token mode fits each?**

*Both retry Claude refusals on a second model with fallback credit. The live tutoring app has to respond no matter what. Our internal summarizer has its own logic for deciding what to do when a discount is rejected.*

Use a different form in each. Fallback credit (beta on the Messages API, header `fallback-credit-2026-07-01`) accepts the refusal's token either way.

For the tutoring app, send `{"token": token, "mode": "best_effort"}` as `fallback_credit_token`. If the token fails, the student still gets an answer, and you pay the normal price.

For the summarizer, keep the plain string. A rejected token then returns a 400 error, which your code can catch before choosing the next step. Remember that a follow-up retry that doesn't continue the partial response can run and bill server tools again.